**Q: Zoom Mail API: listing filters and creating one use the same URL, right?**

Yes. According to the Zoom Mail API reference in the Zoom plugin's rest-api skill (anthropics/knowledge-work-plugins), both operations share the path `/emails/mailboxes/{email}/settings/filters`, and the HTTP method decides what happens:

```
GET  /emails/mailboxes/{email}/settings/filters   # list_email_filters
POST /emails/mailboxes/{email}/settings/filters   # create_email_filter
```

A `GET` request lists the email filters, under the operation ID `list_email_filters`. A `POST` request creates an email filter, under the operation ID `create_email_filter`. Both belong to the Settings.Filters tag, and the base URL is `https://api.zoom.us/v2`. Scope names are defined per operation, so check the Zoom API Hub operation page for the exact scopes each call needs before implementing it.